# Infringement issues beyond the direct-infringement rows in /claim-chart

The `/claim-chart` skill, part of the litigation-legal plugin in Anthropic's claude-for-legal repository, builds patent claim charts that map each claim element against a target such as an accused product. In infringement mode, its Step 5 covers four further issues. The instruction to Claude for all four is "Flag, don't opine."

Induced infringement arises under §271(b). For it the skill cites *Commil USA, LLC v. Cisco Systems, Inc.*, 575 U.S. 632 (2015) and *Global-Tech Appliances, Inc. v. SEB S.A.*, 563 U.S. 754 (2011). Contributory infringement, under §271(c), concerns a component especially made for infringing use. Divided or joint infringement falls under §271(a), and the skill points to the directs/controls test of *Akamai Techs., Inc. v. Limelight Networks, Inc.*, 797 F.3d 1020 (Fed. Cir. 2015) (en banc). Willfulness is the fourth flag, tied to *Halo Elecs., Inc. v. Pulse Elecs., Inc.*, 579 U.S. 93 (2016), with treble damages under §284.

The skill's patent-mode guardrails control how these issues sit in the chart. Indirect infringement is kept separate: induced and contributory theories must not be folded into direct-infringement rows. Two candor rules govern the rows themselves. A construction-dependent row, meaning one that turns on how a disputed claim term is construed, has to state both the construction assumed and the construction under which the mapping fails. A mapping under the doctrine of equivalents (DOE), which rests on function-way-result or insubstantial differences, is not equivalent to a literal mapping, and each element charted that way carries flags for prosecution history estoppel and dedication-to-the-public risk.